**How would we know when someone exports or imports Claude Desktop data on Claude for Government? Is there any log?**

The Claude for Government service keeps no record of these transfers, but your own OpenTelemetry collector can. Set **Telemetry endpoint** on the Config page, and the collector receives a log record named `custom3p_device_transfer_completed` for each saved export and each finished import made through **Export and import between computers**. The record includes the user, the direction of the transfer, and the number of sessions.

One setting can silence it: while **Application event level (Claude Desktop)** is **Off**, the collector gets none of these records, even with an endpoint configured.